`directory_connector_id` is the string path parameter of the Claude API's Delete Connector Request Block endpoint, `DELETE /v1/organizations/connector_request_blocks/{directory_connector_id}`. It holds the ID of the connector's listing in the connector directory, and the value is prefixed `mcpd_`. Connector Requests and Connector Request Blocks expose the same ID as `directory_connector.id`. The endpoint is in the beta Connectors API, available to Claude Enterprise organizations only and not to those with HIPAA readiness enabled.